After every run, the test script for an invoice-extraction service built on Claude prints one line, such as a pass rate of 0.78, and saves nothing else. The team wants to push the number up but cannot tell which invoices failed, why, or how many tokens each one used.

For `/claude-api hillclimb`, the loop that repeatedly runs an eval, reads failures and changes the app, an aggregate score is not enough. Each eval run must capture four things for every case:

- the full transcript
- `model`
- `usage`, meaning the input, output and cache token counts
- the grade dict, which holds the grading result for that case

The loop depends on reading actual transcripts instead of pattern-matching on summary statistics, so the team should extend the script to persist these per-case records before the first round begins.